The `/claude-for-msft-365-install:bootstrap` command in anthropics/financial-services has Claude ask two questions before it writes a bootstrap handler, the HTTPS endpoint that gives the Claude for Office add-in its per-user config. The first is which platform to target: Lambda + API Gateway, Cloud Function, plain Express or something else. The second is where per-user config lives. It can be inline in the handler, which is fine for a pilot, or read from a store.